**Decision Guide: Retrieval Evaluation or End-to-End Evaluation?**

The Claude Cookbook guide "Retrieval augmented generation" (July 2, 2024) gives Python developers two independent measurements of a retrieval augmented generation (RAG) system, and its baseline runs both:

```python
avg_precision, avg_recall, avg_mrr, f1, precisions, recalls, mrrs = evaluate_retrieval(
    retrieve_base, eval_data, db
)
e2e_accuracy, e2e_results = evaluate_end_to_end(answer_query_base, db, eval_data)
```

| | `evaluate_retrieval` | `evaluate_end_to_end` |
|---|---|---|
| Baseline function tested | `retrieve_base` | `answer_query_base` |
| What it checks | Whether the right chunks were fetched | Whether the final answer is correct |
| Recorded time, 100 questions | About 6 seconds in total | About 5 seconds per question, an estimated 8 minutes or so |

**Choose retrieval evaluation when the question is about search quality.** It reports precision (the share of retrieved chunks that are correct), recall (the share of correct chunks that were retrieved) and mean reciprocal rank, or MRR (the average of 1 divided by the position of the first correct chunk). Across 100 questions, the Basic RAG retriever averaged 0.4283 precision, 0.6592 recall and 0.7367 MRR.

**Choose end-to-end evaluation when the question is about final answers.** Every item requires generating an answer and then asking a Claude judge to grade it against a reference, which makes this stage far slower. A full run may hit rate limits depending on your usage tier, and the guide suggests skipping the full end-to-end evaluation when conserving tokens.

**Run both when recording a baseline**, so that retrieval quality and answer quality each have their own figures.

Treat the recorded numbers as history. They came from a run with Claude 3 Haiku generating and Claude 3.5 Sonnet judging, and absolute values may differ on current models.